A platform engineer at an asset manager is writing an internal guide to a portfolio analytics integration for Claude. He expects a long list of functions, one for each type of analysis, and wants the exact names.

The list for the Omega Point connector for Claude is short. It exposes five tools:

```
describe_tool
list_tools
list_write_tools
run_tool
run_write_tool
```

None of the five is named after a specific analysis such as Brinson attribution, intraday positioning or security screening, although the connector offers all of those. Two of the names contain "write": list_write_tools and run_write_tool. The other three are describe_tool, list_tools and run_tool. The engineer copies these five identifiers into his guide and notes that analysts themselves ask Claude in plain language, after authenticating with their own Omega Point credentials.